**This invitation has expired** is the message Anthropic's Verification Portal shows when an enrollment link expires before an admin or owner of the end customer's organization opens it and logs in. The portal also tells the person to ask the platform that sent the link for a new one. As the Claude API developer, you create another enrollment link for the same user profile.